Two conditions establish that a fallback model answered a Claude API request sent with the beta `fallbacks` parameter: a fallback ran, and the final result was not a refusal. The second matters since the backup model may decline too. For the first, content blocks fall short, as sticky turns include no `fallback` block. The dependable evidence is a `fallback_message` entry in the usage iterations, and `response.model` then identifies the serving model.

```typescript
const servedByFallback =
  (response.usage.iterations ?? []).some(
    (entry) => entry.type === "fallback_message",
  ) && response.stop_reason !== "refusal";
```

The example uses the TypeScript SDK.